A chief operating officer at a regional bank has seen new tools bought, installed and then ignored because nobody trained the staff or maintained the setup. Before approving Claude for her analysts, she wants to know what help comes with it.

Claude for Financial Services includes specialized training and support designed for financial professionals, in four parts. There is a six-week implementation program with FSI-specific training, meaning training aimed at the financial services industry. There is technical setup assistance for configuring MCP servers, MCP being the Model Context Protocol that connects Claude to data providers. Her analysts get best practices guidance for financial analysis workflows. Finally, ongoing support covers integration management and optimization. She can plan the rollout around the six-week program and send remaining questions to Anthropic's Sales team.